**What still loads under `managed-mcp.json`**

`managed-mcp.json` gives a Claude Code administrator exclusive control of MCP servers, yet several kinds still load. These include the servers the file defines, servers provided through the `managedMcpServers` managed setting, and in-process servers registered by the app that started the session. Examples of the last kind are the VS Code extension's own server, the desktop app's connectors, and the servers users add to the desktop app. The built-in Claude in Chrome server loads only if the administrator allows it alongside the managed set.